`a-cdn.anthropic.com` and `a-api.anthropic.com` were removed from the network requirements list for third-party (3P) deployments in Claude Desktop v2.16120.0 (2026-09-29). Both hosts had been listed under nonessential telemetry. The app has not contacted either of them since version 2.110.0. Firewall allowlists may drop the two entries, and keeping them in place is harmless.